https://developers.zoom.us/docs/video-sdk/ is the address of Zoom's official Video SDK documentation, while https://devforum.zoom.us/ hosts the Zoom developer forum. A developer building a fully custom video experience on Zoom's infrastructure is directed to this pair of sites by the Zoom plugin for Claude, kept in anthropics/knowledge-work-plugins. They appear under the Resources heading of its Video SDK reference skill, `build-zoom-video-sdk-app`.